`x-ads-campaign-plan` is a planning skill in X Ads - Automations.app, a Claude marketplace plugin of read-only skills for X Ads (Twitter Ads). It maps the business outcome to a measurable result. For awareness, the measure is CPM (cost per thousand impressions), with reach/frequency where available. For traffic, the measures are link clicks and downstream sessions.